Gumroad's customer support team led six feature developments using Claude, as listed in Anthropic's case study. Keyboard shortcuts for replying to tickets streamline response times. Sorting based on creator earnings, the study says, will improve user experience. Assigned tickets were removed from the "all" queue, enhancing workflow efficiency. Support ticket analytics were implemented to provide insights. Help documentation received holistic updates for comprehensive user guidance. Purchase lookup was improved for quicker issue resolution.